At a wholesale plant nursery on a Claude Team plan, the owner, Dmitri, wants Claude to work on the three grower portals his buyers use every day. There is also an auction site where he never wants Claude clicking around, whatever else gets changed later.

The two site access lists in the Claude in Chrome admin controls cover these needs. Claude in Chrome is the browser extension through which Claude reads, clicks and navigates websites for users, and its admin controls are available on Team and Enterprise plans. The allowlist specifies which sites Claude is permitted to access, so the grower portals go there. The blocklist specifies sites Claude should never access, regardless of other settings, so the auction site goes there. The blocklist is an extra layer of protection beyond Claude's default blocked categories. Both lists also govern the Claude Cowork built-in browser.